To demonstrate a verifiable component architecture, Anthropic's How We Claude Code workshop uses a Vite + React todo app rather than the bill-splitting app covered in its first two phases. This separate todo project makes up phase 3 of the workshop and is stored in the folder named `phase-3-verify/`.